**How do I get Claude's response piece by piece in PHP instead of waiting for the whole thing?**

Call `createStream` in place of `create`. The Anthropic PHP SDK streams Claude API responses using Server-Sent Events (SSE), and the returned stream can be looped over with `foreach`, one event per iteration. This example streams from Claude Opus 5.6 and prints the type of each event:

```php
use Anthropic\Messages\Model;

$client = new Client();

$stream = $client->messages->createStream(
    maxTokens: 1024,
    messages: [['role' => 'user', 'content' => 'Hello, Claude']],
    model: Model::CLAUDE_OPUS_5_6,
);

foreach ($stream as $event) {
    echo $event->type . PHP_EOL;
}
```

Events arrive incrementally only if your HTTP client delivers the body incrementally. The SDK configures Guzzle for that automatically when Guzzle is the client it discovers.